# Glossary: the token sources in a Claude API tool use request

Tool use (function calling) lets Claude call functions that you define or that Anthropic provides. Each entry below is a place where it adds billable tokens.

**`tools` parameter.** The list of tools offered to Claude in a request. Its contents are input tokens: every tool name, every description and every schema. In this definition, all three parts count:

```python
tools = [
    {
        "name": "get_weather",
        "description": "Get the current weather for a given location.",
        "input_schema": {
            "type": "object",
            "properties": {"location": {"type": "string"}},
            "required": ["location"],
        },
    }
]
```

**`tool_use` block.** The content block in which Claude asks for a tool to be run with particular input. These blocks contribute tokens on both sides, in API responses and in API requests.

**`tool_result` block.** The content block in which your application returns what a client tool produced. Its tokens fall on the request side.

**Tool use system prompt.** A special system prompt that the API includes automatically once a request uses `tools`, and which enables tool use. Its token count excludes the three sources above and comes in addition to them. To get a request's total cost, the count is added to the normal input and output tokens.

**Per-model count.** The published size of the tool use system prompt for a given model, such as 285 tokens for Claude Opus 5.6 with `tool_choice` set to `auto` or `none`. These figures hold when one or more tools are supplied.

**Zero case.** The situation where the system prompt overhead vanishes: the request supplies no `tools` and the tool choice is `none`, so 0 additional system prompt tokens are used. A request that does supply a tool and sets `none` pays the model's `auto`/`none` count.